**Q: For computed dates and dollar figures in a Claude for Legal skill, a "please verify" note on the surrounding paragraph should do the job, yes?**

No. The contributing guide for anthropics/claude-for-legal says to attach provenance tags, the bracketed notes that flag where a figure came from or that it needs checking, to numbers and not to paragraphs. Its reason is that tags on surrounding prose get lost, while tags on the load-bearing digit do not.

It gives two examples. Next to a date:

```
[model calculation — verify against the notice clause]
```

On the line where a back-pay number appears:

```
[verify — consult wage-and-hour counsel before asserting or paying]
```